**Two adjustments after removing `between_tools` for Claude Opus 5.6**

Less thinking and enough space for the thinking that remains are separate goals, and a move from Claude Sonnet 5.5 to Claude Opus 5.6 handles each with its own Messages API setting. Take this starting request:

```json
{
  "model": "claude-sonnet-5-5",
  "max_tokens": 4096,
  "thinking": { "type": "between_tools" },
  "messages": [{ "role": "user", "content": "..." }]
}
```

For `claude-opus-5-6`, drop the `thinking` line, which that model rejects with a 400 error. Reduce thinking with a lower effort level, such as `"output_config": {"effort": "low"}`. Make space for it with a larger output limit, such as `"max_tokens": 16000`.